**Q: We already run MDM on every laptop. Are server-managed settings the toughest way to enforce Claude Code policy, or is there something stricter?**

Endpoint-managed settings on your MDM-enrolled devices give stronger enforcement guarantees. Server-managed settings, which Claude Code fetches from Anthropic's servers on Team and Enterprise plans, are a client-side control. Endpoint-managed settings are deployed directly to devices through MDM configuration profiles, registry policies, or managed settings files, and the settings file can be protected from user modification at the OS level. One limit applies: endpoint-managed settings don't reach cloud sessions in Anthropic-hosted environments, so if your developers run cloud sessions, configure server-managed settings as well.